# Server-side fallback: concept and availability

Server-side fallback is a beta feature of Claude Platform that handles refusals without a second request from the client. When the requested model refuses, the API retries the request on another model within the same call and sends back a single response. The application writes no retry logic for that step.

The feature is switched on with the beta header `server-side-fallback-2026-07-01`. Two platforms offer it, both in beta: the Claude API and Claude Models on Google Cloud (Anthropic managed). The supported models are:

- `claude-fable-5-2`, `claude-fable-5-1` and `claude-fable-5`
- `claude-mythos-5-2` and `claude-mythos-5-1`
- `claude-opus-5-6`, `claude-opus-5-5` and `claude-opus-5`
- `claude-sonnet-5-6` and `claude-sonnet-5-5`

Streaming adds a question of timing. A streamed response delivers text as it is produced, and the refusal can come after some of that text has reached the client. In that case the second model takes over partway through the stream. One response can therefore contain text from two models. Any application that displays a model label or records which model wrote a reply has to watch the stream for that handover, because the model named in the request may not be the one that answered.

The retry does not guarantee an answer. A stream can still finish with the stop reason `refusal`, which means that no model answered. The application should then throw away whatever text the stream delivered.